**Do the file and my question to Claude go in separate messages? I assumed one message carries the attachment and the next carries the prompt.**

One user message can hold both. In a Messages API request from the Anthropic Ruby SDK, `content` is an array of blocks, so place a `document` block for the uploaded file next to a `text` block for the instruction. Below, `file` is the object returned by `client.files.upload`:

```ruby
message = client.messages.create(
  model: :"claude-opus-5-6",
  max_tokens: 16000,
  messages: [{
    role: "user",
    content: [
      { type: "document", source: { type: "file", file_id: file.id } },
      { type: "text", text: "Summarize this document." }
    ]
  }]
)
```

For an uploaded image, the first block's `type` is `"image"`. The Claude Files API has left beta, so no beta header is involved; uploading through `client.files` requires SDK 1.64.0 or later.